**For organization webhooks, is the whole endpoint record encrypted with our CMEK key, URL included?**

No, the record is split between two keys. On Claude Platform, customer-managed encryption keys (CMEK) cover three fields of an organization webhook (beta) endpoint: the name, the description and the signing secret. Those three are encrypted with your key if your Default Workspace uses a key, so that workspace is the one to check. Every other field stays encrypted with Anthropic's key, and that includes the endpoint URL and the event types. The URL you asked about is therefore under Anthropic's key even when the Default Workspace has your key attached.